**A different SDK client and fewer features**

Agent code written against the Claude API should be reviewed before it is pointed at Amazon Bedrock, where the SDK client is different and the feature set is smaller. On Microsoft Foundry or Vertex AI the code cannot run, since the product is not supported there. The product is Managed Agents, which is in beta on Bedrock, on Claude Platform on AWS and on the Claude API.